**`budget_tokens` and Claude Sonnet 5**

`budget_tokens` belongs to manual extended thinking, which is requested in this shape:

```text
thinking: {type: "enabled", budget_tokens: N}
```

Claude Sonnet 5 does not support this configuration and answers it with a 400 error. Manual extended thinking was deprecated on Claude Sonnet 4.6 and has been removed on Claude Sonnet 5. Its replacement is adaptive thinking, on by default for this model, used together with the effort parameter.